# How to add an Amazon Bedrock Mantle upstream to the Claude apps gateway

The `mantle` provider sends inference from the Claude apps gateway to Amazon Bedrock's Mantle endpoint. These steps add it to `gateway.yaml`.

1. **Check versions and guardrails.** Every gateway replica needs Claude Code v2.1.283 or later. Requests sent to Mantle get no Bedrock guardrail, and the gateway refuses to start if a `mantle` upstream is listed while any `bedrock` upstream sets `guardrail`.

2. **Add the upstream with its two required fields.** `region` determines the endpoint, `https://bedrock-mantle.<region>.api.aws/anthropic`. `models` lists what your AWS account has been granted on Mantle, using the names that clients send.

   ```yaml
   upstreams:
     - provider: mantle
       region: us-east-1
       models: [claude-opus-4-7, claude-haiku-4-5]   # required
       auth: {}                           # AWS default credential chain
     - provider: bedrock
       region: us-east-1
       auth: {}
   ```

   Only the two listed models go to Mantle. Any other model skips to the next upstream, which is why a `bedrock` upstream follows.

3. **Set credentials and permissions.** The optional `auth` block accepts the keys that an Amazon Bedrock upstream's `auth` block accepts. Grant Mantle's IAM actions to the upstream's AWS identity, or to its `assume_role` role if you set one (`assume_role` on `mantle` needs v2.1.318 or later).

4. **Override the endpoint only when needed.** A `base_url` value replaces the derived address, and it has to end with the `/anthropic` path.

5. **Register model IDs the gateway doesn't know.** Add an entry to the top-level `models:` block whose `upstream_model` maps this upstream's name to the Mantle model ID. Then add the entry's `id` to the upstream's own `models` field as well.

The gateway reads its configuration once, at startup, so restart it with `claude gateway --config /path/to/gateway.yaml` to apply the change.